**Settings that keep claude.ai skills out of a terminal session**

When an organization's managed settings lock skills to plugin sources, Claude Code terminal sessions don't download the skills enabled on a user's claude.ai account, and `CLAUDE_CODE_SYNC_SKILLS` makes no difference. A user can produce the same result at launch, again regardless of that variable, by leaving the user-level source out of the settings Claude Code loads. That happens when `user` is missing from the list passed to `--setting-sources`.